An interior design assistant holds long back-and-forth sessions and resends Claude's earlier reasoning with each request. Its developer sums every piece of text by hand and cannot tell whether that reasoning belongs in the total.

The answer depends on which turn the reasoning comes from. Reasoning is carried in thinking blocks. Thinking in the current assistant turn counts toward input tokens. Thinking blocks from previous assistant turns follow the model: on models that keep all prior turns they count, and on models that keep only the last turn the API strips them, so they do not count.

A hand-made sum has to encode both rules. The Claude token counting endpoint, `messages/count_tokens`, takes the conversation with its thinking blocks included. Calling it with the `model` that the assistant uses returns an estimated `input_tokens` total for that model.